**Old phone-to-computer conversations with Claude**

Conversations from the limited beta in which a phone message set Claude working on a computer are not relocated automatically. These are Dispatch chats, named for the Claude Cowork feature Dispatch, which has been retired. Whether they move is up to the user: without that decision, they don't. Guidance on keeping them is at https://support.claude.com/en/articles/13947068, along with information on where to work next.